**Recipe: asking a strong model to challenge an eval's labels**

A label is an eval's record of what counts as correct for a case. In an eval for a Claude API application, a label can be one that a sensible person would dispute, and a periodic review by a strong model is a way to find such labels.

**Ingredients**

- the cases
- the rubric, the criteria that the grader applies
- a few graded transcripts, so the reviewer can see how the rubric was applied in practice

**The question**

Ask the model where a reasonable person would disagree with the label. An illustrative prompt:

```text
Below are an eval's cases, its rubric, and several graded transcripts.
Where would a reasonable person disagree with the label?

Cases: ...
Rubric: ...
Graded transcripts: ...
```

**When to run it**

Repeat the review periodically rather than once. It does not depend on an audit having found a problem: it is one of two practices worth adopting even after an eval passes its audit cleanly. The other is treating the eval as a living suite that keeps changing over time.

**When the set is large**

A case set may hold hundreds of items, too many to read inline, so the eval health checklist audits cases in three tiers. Tier 1 is a script that checks the full set for duplicates, label balance, length distributions and malformed rows. Tier 2 is a close read of twenty to fifty sampled cases. The tier-3 auditor is the review in this recipe at larger scale: a strong model looking for labels that reasonable people would contest.